The California plausibility-band file in Anthropic's legal-clinic plugin is laid out with one row per deadline type that the clinic sees regularly. Each row's typical range is a plausibility window, not a holding. A Notes column cites the governing rule so that the student has somewhere to recompute against. On local rules, the file says "Always confirm," and it describes itself as "a plausibility check, not a substitute for the court's own rule."